**I'm putting together some slides with the Golden Hour theme from Anthropic's theme-factory skill, and I'd assumed Terracotta was the lead accent since it feels the most like autumn to me. Have I got that right?**

No, Terracotta is the secondary color. In the Golden Hour theme, which belongs to the theme-factory skill in the anthropics/skills repository on GitHub, the bold primary accent is Mustard Yellow, `#f4a900`. Terracotta, `#c1666b`, is labeled the warm secondary color. So for your slides, the yellow takes the lead accent role and the terracotta sits behind it. The palette's two remaining colors have other jobs: Warm Beige (`#d4b896`) is for neutral backgrounds and Chocolate Brown (`#4a403a`) is for dark text and anchors.